A subscription that an MCP server turns away should leave nothing set up in the upstream system. Because the `on_subscribe` hook is where upstream listeners get created, the check for too many subscriptions belongs ahead of it. SEP-3415 (MCP Events Extension, created 2026-10-05) recommends this order at SHOULD level in its non-normative server SDK guidance: apply the subscription limit, `ResourceExhausted`, first, and call the hook afterwards.